Gareth habitually stages files with a broad `git add` and ships his web app with a script that bundles the project folder. After a vulnerability scan, he wonders whether the report could end up in a commit or on the server.

A scan by the Claude Security plugin in Claude Code makes one change to his checkout: the `CLAUDE-SECURITY-<timestamp>/` results directory. That directory carries its own `.gitignore`, so a stray `git add` doesn't sweep a report into a commit.

Deployment needs more care. Some packaging and deploy tools don't read that `.gitignore`, so Gareth moves report directories out while he packages or deploys.

Should he later want a report kept in history as an audit trail, he deletes that one `.gitignore` file and commits the directory.